**`ArgumentError` in the Claude Ruby SDK, and its Python and TypeScript equivalents**

`ArgumentError` is what the Claude Ruby SDK raises when a request without streaming sets `max_tokens` over 21,333. The Python SDK raises `ValueError` for the same condition, and the TypeScript SDK raises `AnthropicError`. All three come from a check inside the SDK, as the Claude API has no such rule. Streaming requests aren't subject to the check, and a stream can be used to get one complete message.